With an invite in hand, a game developer from Sapporo sat down to plan her day at Anthropic's Tokyo event. She follows talks most easily in Japanese and wanted to know how the program was laid out.

Code with Claude: Extended Tokyo, on 11 June 2026, was organized into three tracks. The Founder stage featured founders and technical leaders from startups built on Claude, the Builder stage featured working demos and real code, and Workshops were hands-on sessions. Several stage sessions were marked as presented in Japanese. On the Builder stage, that was "How to integrate Claude into your daily life" (11:30–12:00). On the Founder stage, they were "The last mile is the spec" (13:15–13:45) and "Code less, query more with sub-agents and data" (14:00–14:30).